**My understanding is that the database command in the Lovable plugin for Claude Code only reports whether the database is up. Am I missing something?**

It does a good deal more than that. The Lovable plugin's `/lovable:db` command manages a Lovable project's Cloud Postgres database. Checking status is one of four things it handles; it can also provision new databases, run SQL queries and retrieve connection info. A request such as "show me all users in my app's database" is a typical use. One condition to know about: before executing any SQL that writes data or alters the schema, the plugin asks you to confirm.